**`bash` call order with async tools**

In a Claude Managed Agents cloud environment with async tools (beta), all the scripts of a thread share the thread's shell. The server can therefore delay a `bash` call until the thread's running `bash` call ends, even when a different script made that call. A call that waits for your confirmation doesn't hold the shell, so later calls can run first. In a self-hosted sandbox, several `bash` calls can be open at the same time, and the worker determines which shell runs each one.